# How to label Compliance API settings updates in plain language with Python

The Compliance API's `GET /v1/compliance/activities` returns activities in a `data` array. An activity of kind `ClaudeOrganizationSettingsUpdated` lists changed organization settings in `updates`, identified by `type` strings that a short lookup table can turn into readable text.

1. Write one label per type, and keep similar types separate. Installed artifact apps have two settings: one lets them ask members for desktop features such as notifications and keyboard shortcuts, and another lets them ask for full access to the computer.
2. Use the setting's name where it has one. "Project coordinator" decides whether members may work in projects that Claude coordinates, the ones whose `is_coordinated` is true. "Allow plugin-listed web requests" lets plugins make the web requests they list.
3. Say where Claude Science code runs. The local execution setting refers to the member's own computer, in the Claude desktop app's virtual machine.
4. Fall back to the raw string for types that the table lacks.

```python
LABELS = {
    "artifact_app_permissions_enabled": "Installed artifact apps may ask for desktop features",
    "artifact_app_full_access_enabled": "Installed artifact apps may ask for full computer access",
    "coordinated_projects_enabled": "Project coordinator",
    "claude_science_local_execution_enabled": "Claude Science may run code on members' computers",
    "claude_science_auto_review_enabled": "Members may turn on Claude Science auto-review",
    "claude_science_saved_work_import_enabled": "Members may add Claude Science app work saved on their computer to Claude",
    "plugin_listed_web_requests_enabled": "Allow plugin-listed web requests",
    "member_chat_api_keys_enabled": "Members may save their own API keys for sites plugins use in chats",
}

def print_updates(activity):
    for update in activity.get("updates", []):
        kind = update.get("type")
        print(LABELS.get(kind, kind), update.get("previous_value"), "->", update.get("current_value"))
```

For these eight types both values are optional booleans or null, which is why the code reads them with `get`.